**Support thread: saved conversations and thinking on Claude Haiku 5.5**

> We upgraded from Claude Haiku 4.5 to Claude Haiku 5.5. A contractor with their own, unrelated account wants to replay our saved conversations, thinking included. We also want to fix a thinking budget, and our token counts look inflated. What should we know?

**Reply**

On replaying: a thinking block, the part of a response that holds the model's thinking, is tied to its origin on Claude Haiku 5.5. It functions only in the account that generated it, or in an account linked to that one. Your contractor's account is neither, so the blocks you saved won't work there.

On the budget: setting `budget_tokens` by hand is extended thinking, a mode that belongs to earlier models. Claude Haiku 5.5 uses adaptive thinking instead. The model judges how much thought a request deserves, and you influence that judgment through the effort parameter. Leave effort unset on the Claude API and you get `medium`.

If the contractor benchmarks larger models too, the starting points are not all equal. Claude Sonnet 5.6 and Claude Opus 5.6 also default to `medium` on the Claude API, but Claude Fable 5.2 defaults to `high`. Adaptive thinking is always on for those three. Any model that lists no default effort doesn't accept the parameter at all.

On the counts: they are expected. Claude Haiku 5.5 shares the newer tokenizer of Claude 4.7 and later models, so unchanged text measures approximately 30 percent more tokens than it did on Claude Haiku 4.5. A 10,000-token conversation now lands near 13,000.